**Line-by-line critique: the send loop of a warehouse inventory assistant**

The assistant runs on Claude Mythos 5.2 through the Claude API. Under that model's preserved thinking, changing already-sent messages invalidates every `thinking` block after the change. This Python function prepares each request:

```python
def prepare(history, user_text, tokens_left):
    msgs = history[-20:]
    for m in msgs:
        if isinstance(m["content"], list):
            m["content"] = [b for b in m["content"]
                            if b["type"] != "thinking" or b["thinking"]]
    history.append({"role": "user", "content": user_text})
    status = f"\n<status>{tokens_left} tokens left</status>"
    return msgs + [{"role": "user", "content": user_text + status}]
```

**`history[-20:]`** is keep-last-N. It belongs to a family of history edits that also includes sliding windows, client-side summaries, "micro-compaction" of old tool results, media caps, reordering, and context-length recovery after an error. If someone proposes a summary as the replacement, first settle whether turns would be replayed verbatim after it, because the fix recipe depends on that.

**The comprehension** keeps a thinking block only when its text is non-empty. The text is empty by default and the reasoning travels in the `signature`, so this line filters valid blocks as surely as an explicit rule against `thinking` or `redacted_thinking` would.

**The status line** is sent but never stored. The next request replays the turn without it, which edits that turn. Reminders and token counts behave the same way, whether the next request removes them or rebuilds them.

Would tooling have caught this? `prefix_diff.py --scan` looks for slicing of the messages array and filtered thinking blocks, along with tool results trimmed later, reminder tags stripped by regex, round trips through the app's message model, media caps and URL re-signing. Any hit is only a regex lead. These three comments become findings once the pair diff of consecutive requests or the API's response confirms them.